**My stream runs past `timeout` (Anthropic TypeScript SDK)**

*I set a one-minute `timeout` in `@anthropic-ai/sdk` expecting a hard cutoff. Regular calls respect it, but streamed responses keep going for minutes. Why the difference?*

What `timeout` measures depends on the kind of request.

With a non-streaming request, the Claude API sends the response headers only when the response is complete. The limit therefore spans the entire time Claude spends responding, and it includes reading the response body too.

With a streaming request or a file download, the limit applies only to the wait for response headers. A stream that has begun is not ended by `timeout`. To stop a `client.messages.stream()` stream yourself, call `abort()` on it.